**How the Anthropic PHP client finds its credentials**

Every Claude Managed Agents call in PHP goes through an instance of `Anthropic\Client`. The class comes from the Anthropic SDK, which is added to a project together with the Guzzle package by running `composer require "anthropic-ai/sdk" "guzzlehttp/guzzle"`. The client can be built in two ways, and they differ in where the credential comes from.

The default construction passes nothing:

```php
use Anthropic\Client;

$client = new Client();
```

Here the SDK looks outside the program, in the surrounding environment. It can resolve any of three things: an `ANTHROPIC_API_KEY` environment variable, an `ANTHROPIC_AUTH_TOKEN` environment variable, or a profile from `ant auth login`, a command of the Anthropic CLI. A developer who has set one of the variables, or who has logged in with `ant`, runs the same line of PHP unchanged, and no secret appears in the file. For local development this is the form to prefer.

The second construction names the key:

```php
$client = new Client(apiKey: 'your-api-key');
```

The `apiKey:` argument exists for one situation: the program must inject one particular key into the client. It is the exception. The string `'your-api-key'` above is a placeholder, and replacing it with a real key typed into the code would be hardcoding, which should be avoided.

The choice therefore rests on one question, whether a specific key has to be injected. If not, leave the parentheses empty and let one of the three environment sources supply the credential.